Default buffering of tool-input parameters in the Claude API means that a parameter must be fully generated and validated before any part of it streams. Its visible effect depends on the size of the argument. With a tiny input such as `{"location": "Paris"}`, the buffering is invisible. With a tool that accepts a file body, a code block or a document, the client receives nothing until the entire parameter exists, so these are the tools for which the buffering matters.